**Denying non-allowlisted hosts and guiding workflow size**

To make sandboxed commands deterministically deny hosts that are not on the allowlist, the Claude Agent SDK for TypeScript has a network setting under `sandbox`, namely `sandbox.network.strictAllowlist`. A separate need, setting the advisory size guideline for dynamic workflows, is met by `workflowSizeGuideline`. Both names entered the SDK settings types in release 0.3.219.